Key rotation for the Claude API means creating new API keys and deactivating the old ones. It should happen regularly, on a consistent schedule; every 90 days is an example interval, not a fixed requirement. The routine helps minimize the potential risk if a key is ever compromised, which matters because anyone who obtains and uses a key incurs charges on the owner's Claude Console account.